**Writing validation for incoming Claude bash tool calls. Should an input with no `command` always be rejected as malformed?**

Not always. In a call to the Claude API bash tool (`bash_20250124`), `command` is the input field holding the bash command to run, and it normally has to be present:

```json
{"command": "ls -la *.py"}
```

The exception is the optional `restart` field. `command` is required unless Claude is using `restart`, so the following input is valid even though it names no command:

```json
{"restart": true}
```

Have your validator test for `restart` first, and treat `command` as mandatory in the remaining cases. Claude sets these fields itself when it calls the tool.